A supplier asked to bid needs to know which event the request concerns, which package and drawing revision to quote, when to reply, where the bid goes and whom to approach on technical matters. It must also be told that its bid has to follow the format the package mandates. Together with the addressee, and with the event reference placed in the subject, these are the required elements of every step 9 email draft in Claude for Manufacturing's `supplier-quote-request` skill.